Before an MCP server gets built with Anthropic's `mcp-server-dev` plugin, several decisions come first: what the use case is, whether to deploy as remote HTTP, MCPB or local stdio, and which tool-design pattern fits. MCPB here means a local stdio server packaged with its runtime. The skill that makes these decisions and then routes to a specialized skill is the plugin's entry point, `build-mcp-server`.